**Finding the permission mode picker and connector prompts**

Users who look under Claude Desktop's message box for a task's permission mode row won't find it in third-party (3P) deployments that allow Auto or Skip all approvals. Version 20.12914.0 relocated it on 2026-12-31 to an entry called Permission mode, with a nearby icon signaling every mode except Auto. That release put organization connectors' files and ready-made prompts in the same place for chats and tasks on the user's computer, provided the connector offers any. Both now live in the message box's + menu.